# Code review: a Claude Code step for CI

A teammate proposes this line for a CI job. The file `ci-settings.json` defines a hook, which is a rule that Claude Code itself applies, and the job depends on it.

```bash
claude --bare -p "Fix the failing lint errors." --settings ci-settings.json
```

**Blocking: the hook never fires.** `--settings`, like `--append-system-prompt` and `--mcp-config`, explicitly passes in something the run needs. Hooks are the exception: those supplied through `--settings` don't run under `--bare`. Since this job needs its hook, remove `--bare`.

**If you keep `--bare` anyway.** Know what it leaves out: hooks, skills, MCP servers and `CLAUDE.md` files from the repo and the home directory. It also doesn't use a claude.ai login, so the job would need `ANTHROPIC_API_KEY`, an `apiKeyHelper` in the `--settings` file, or cloud provider credentials.

**Blocking: no cap.** An unattended run needs something that stops it. With `-p`, add `--max-turns` or `--max-budget-usd`; a spend limit also counts.

**Blocking: no boundary.** Limit what the run can touch. Options include permission rules, `dontAsk` mode, a container or VM, a worktree (a separate checkout), or a single branch it may push to.

**Suggestion: parseable output.** `--output-format json` returns one result object for the next step to parse. To follow events as they happen, use `stream-json` together with `--verbose`.

**Question: who signs off?** Send the result to a PR, a comment or a summary, and have a person approve the merge or deploy.

Revised:

```bash
claude -p "Fix the failing lint errors." \
  --settings ci-settings.json \
  --allowedTools "Read,Edit" \
  --permission-mode dontAsk \
  --max-turns 20 \
  --output-format json
```